**Design note: one daemon shared by many shells in `mcpdo`**

`mcpdo`, the experimental Model Context Protocol (MCP) client in `@modelcontextprotocol/inspector`, does not hold connections in the process you type. A local background daemon named `mcpdod` holds them. `mcpdo` starts it on demand and shuts it down after its last connection closes, and nobody launches it by hand. Several behaviors deal with the fact that many shells share this daemon.

*Environment.* When `mcpdo connect` starts a stdio server, the server gets the working directory and command resolution of the shell that ran `connect`, rather than those of the daemon. In `mcpdo connect node build/index.js`, both the bare name `node` and the relative path resolve as they would in that shell.

*Concurrency.* Calls on one connection are serialized. If two shells send commands to it, the second queues behind the first. While a call is parked on an elicitation (a server question awaiting an answer), further calls on that connection are refused until the answer arrives. A slow call never holds up a different connection.

*Default target.* A command with no connection name goes to the most recently used connection, but only on an interactive TTY. You can set that default with `mcpdo connections/use <name>`, which sends nothing to the server. Scripts and agents, whose stdin is not a TTY, get an error for an unqualified command, so that a background job cannot act on whichever server was used last. `MCP_ALLOW_DEFAULT_CONNECTION=1` lifts that restriction.